**Cost postmortem: an unplanned code execution charge on the Claude API**

*Summary.* A reporting pipeline that uses the Claude API code execution tool recorded 2,150 hours of execution time in one month. The team had budgeted for tokens alone.

*Charge.* An organization's first 1,550 hours each month are free, and additional usage costs $0.05 USD per hour, per container. The overage was 2,150 − 1,550 = 600 hours, or $30 USD.

*Contributing causes.*

1. **A web tool was removed.** The prototype's requests included `web_fetch_20260209`. When a request contains that tool (or a later version), or `web_search_20260209` (or a later version), code execution costs only the standard input and output tokens. The production build dropped web fetch and had no web search tool, which moved it to billing by execution time, a meter kept apart from token usage.
2. **Files were attached to every request.** The pipeline included a data file even for questions that needed no code. Under time-based billing, included files are preloaded onto the container, so execution time is billed whether or not the tool is called.
3. **The forecast used raw script duration.** It ignored the 5-minute minimum on execution time.
4. **The allowance was treated as the team's own.** The 1,550 hours belong to the organization.

*Actions.*

- Include files only in requests that need them.
- Apply the 5-minute minimum in forecasts for any workload that has no qualifying web search or web fetch tool.
- Add a third line to the cost model. A tool use request is priced on input tokens (the `tools` parameter among them) and output tokens, and server-side tools can add usage-based charges on top.